**Need a cheat sheet: primary thread stopped, scripts open, I send a message. Outcomes?**

There are three, for Claude Managed Agents with async tools (beta). An `exhausted` error here is a `session.error` event whose `retry_status` has the type `exhausted`.

* **400 error:** the stop was the budget.
* **Scripts stay open:** the stop was a refusal, a `billing_error`, the tool use or compaction limit, or another `exhausted` error from a model request.
* **Scripts end:** the stop was another `exhausted` error from outside a model request.

The last outcome requires that the message comes before the thread goes idle, and a script that waits only on you stays open. That rule doesn't cover an error that comes as a thread starts to run again.